# Compaction in the TypeScript tool runner after API version 2026-10-21

Compaction means summarizing a conversation. The tool runner in the Claude API's TypeScript SDK, created with `client.beta.messages.toolRunner()`, once did this on the client side, sending an extra request to obtain the summary. With the move from API version `2023-06-01` to `2026-10-21`, that mechanism is removed from both the TypeScript and Ruby tool runners. Server-side compaction takes its place, and it produces the summary inside the API.

In TypeScript, where `@anthropic-ai/sdk` 1.0.0 is the first release to use `2026-10-21`, two things disappear: the `compactionControl` option and the module `@anthropic-ai/sdk/lib/tools/CompactionControl`. The option had been unusable since v0.129.0, in which passing it threw an `AnthropicError`. It is not part of the tool runner's parameters type, so the compiler flags it as an unknown property.

The old form set a threshold on the client:

```typescript
const runner = client.beta.messages.toolRunner({
  // ...
  compactionControl: { enabled: true, contextTokenThreshold: 100_000 }
});
```

The equivalent now names the `compact-2026-01-12` beta and adds a `compact_20260112` edit under `context_management`:

```typescript
const runner = client.beta.messages.toolRunner({
  // ...
  betas: ["compact-2026-01-12"],
  context_management: {
    edits: [{ type: "compact_20260112", trigger: { type: "input_tokens", value: 100_000 } }]
  }
});
```

The `trigger` carries the number that `contextTokenThreshold` used to hold, expressed in input tokens. It has a floor of 50,000 tokens, so an old threshold below that cannot be copied across unchanged. Server-side compaction has further options, among them `pause_after_compaction` and custom `instructions`.